When a Claude-powered app is iterated against an eval to cut cost, a metric such as accuracy is not pushed upward. It serves as a guardrail that may not regress beyond noise, as does every recorded metric other than the target. Meanwhile the per-round analyzer focuses on the primary target, and the condition for stopping is worded in terms of the chosen metric. All three of these settings follow from one decision, the hillclimb's goal.